**One rate-limit error took down my whole batch**

*A single 429 hit during my Claude eval, my `while True` retry fired immediately, and soon everything fell over. How should this be written?*

Zero-delay retries behave that way: under rate limits they multiply cost invisibly and can turn one transient 429 into a torn-down batch. For 429 and overloaded errors, make three changes.

1. Back off between attempts, with jitter (random variation in the wait).
2. Cap the number of attempts.
3. Record the retry count with the attempt.

The third change is about visibility. You should be able to compare attempts run with attempts scored by reading the eval's own data, without discovering the gap on your bill.